# Worked example: a weekday schedule on Google Cloud (Anthropic managed)

A team has a Claude Managed Agents deployment that compiles yesterday's orders into a report, and wants it to run every weekday morning. A deployment is a configured instance of an agent, and its schedule is set through the beta Update Deployment endpoint, `POST /v1/deployments/{deployment_id}`. The team calls Claude through Google Cloud (Anthropic managed) and uses curl.

**The address.** Starting from `https://claude.googleapis.com/v1`, the path names the project, the location `global` and the workspace. The segment `/invoke` follows, and the usual `/v1/deployments/$DEPLOYMENT_ID` closes the URL, which is why `v1` occurs twice.

**The credential.** The bearer token is a Google access token drawn from application default credentials. The command `gcloud auth application-default print-access-token` prints it, and shell substitution places it in the `Authorization` header.

**The change.** The body sets `schedule` to the cron expression `0 9 * * 1-5` in the `America/Los_Angeles` timezone, with `type` equal to `cron`.

```bash
curl https://claude.googleapis.com/v1/projects/$ANTHROPIC_GOOGLE_CLOUD_PROJECT/locations/global/workspaces/$ANTHROPIC_GOOGLE_CLOUD_WORKSPACE_ID/invoke/v1/deployments/$DEPLOYMENT_ID \
    -H 'Content-Type: application/json' \
    -H 'anthropic-version: 2026-10-21' \
    -H 'anthropic-beta: managed-agents-2026-04-01' \
    -H "Authorization: Bearer $(gcloud auth application-default print-access-token)" \
    -d '{
          "schedule": {
            "expression": "0 9 * * 1-5",
            "timezone": "America/Los_Angeles",
            "type": "cron"
          }
        }'
```

Because the body mentions only `schedule`, the deployment's agent, name, environment and initial events are preserved. If the team made the same change on Claude Platform on AWS, the JSON after `-d` would not need a single edit, although the URL and the authentication would differ.